No single person's or customer's behavior is the subject of Anthropic's research runs or aggregate product-usage studies with its privacy-preserving analysis system. Every insight from those runs concerns wide patterns across aggregated data and nothing narrower. The system in question is called Clio. Safety-focused runs are a separate case, as they use another version of Clio whose output can be traced to particular accounts under strict access controls.